**`CLAUDE_CODE_DISABLE_AGENT_VIEW`**

`CLAUDE_CODE_DISABLE_AGENT_VIEW` is a variable that turns off Claude Code's agent view for one session. It is the per-session counterpart of the `disableAgentView` setting, which turns off `claude agents`, `--bg`, `/background`, and the on-demand supervisor when set to `true`. Neither control can undo the other: once the variable or the setting has turned agent view off, the remaining one cannot turn it back on.